Lena administers Claude for a manufacturing company and wants to try automatic model selection with the engineering group before offering it to everyone. She also has a few power users who insist on choosing their own model.

Auto, the model router Anthropic released in beta for Claude Enterprise on December 14, 2026, fits both needs. It is opt-in only, so nothing changes until an admin enables it. Lena can switch it on for the whole organization or only for custom roles, such as one covering her engineers. For the members who get it, Auto becomes the default in the model picker. It isn't forced on them, though: they can still switch to any other model available to them. Anthropic's Help Center explains how to turn Auto on.